**Comparison: which Zoom Contact Center list endpoints have their own scope**

The granular scopes reference in the Zoom plugin (part of Anthropic's knowledge-work-plugins repository) treats listing in two ways. Some Zoom Contact Center groups give the list endpoint a dedicated OAuth scope, and others reuse the read scope that fetches a single record.

| Group | Get one record | List records |
|---|---|---|
| Agent Statuses | `contact_center:read:system_status:admin` | `contact_center:read:list_system_statues:admin` |
| Dispositions | `contact_center:read:disposition:admin` | `contact_center:read:list_dispositions:admin` |
| Disposition sets | `contact_center:read:disposition_set:admin` | `contact_center:read:list_disposition_sets:admin` |
| Engagements | `contact_center:read:engagement:admin` | `contact_center:read:list_engagements:admin` |
| Flows | `contact_center:read:flow:admin` | `contact_center:read:list_flows:admin` |
| Outbound campaigns | `contact_center:read:outbound_campaign:admin` | same scope |
| Assets and asset categories | `contact_center:read:asset_library:admin` | same scope |

In the first five rows, an app that both lists and gets records calls endpoints under two scopes. The Agent Statuses list scope carries an unusual spelling: the reference writes "statues" where the endpoint name says "statuses".

The single-record scopes sometimes reach further than their names suggest. The engagement read scope also returns an engagement's events and its survey. The flow read scope also covers exporting a flow, listing a flow's entry points and listing entry points, even though listing the flows themselves needs `list_flows`.

Outbound campaigns and the Asset Library are the shared cases. One read scope handles getting and listing campaigns, and one read scope handles getting and listing both assets and asset categories.